**The account-research skill (Common Room plugin)**

`account-research` is a skill in the partner-built Common Room plugin, kept in Anthropic's knowledge-work-plugins GitHub repository. It researches a company using Common Room data, and it covers companies that are not yet in the user's workspace. Its triggers include "research [company]", "tell me about [domain]", "pull up signals for [account]", "what's the tech stack at [domain]", "who's on the buying committee at [company]" and "who are we missing at [company]". Any other account-level question also triggers it.